**I read that about 1 pause in 20 means "buy the 1-hour prompt cache." Does that hold on Claude Opus 5.5 when those pauses are coffee-break length?**

Not in that case, because a model-specific rule overrides the general one. On Claude Opus 5.5 and Claude Sonnet 5.5, use the 5-minute cache with keep-alive requests (extra requests that refresh it) when both conditions hold: only 1 or 2 gaps in 20 land between 5 minutes and an hour, and no pause exceeds about half an hour.

At default effort, Anthropic measured keep-alive at 8% to 13% below the 1-hour duration on Opus 5.5 and 8% to 16% below on Sonnet 5.5. The keep-alive requests in those tests were sent with `max_tokens: 1`.